# Code review: a repair script for Claude Code's npm `ENOTEMPTY` error

A teammate proposed this macOS and Linux script for the case where npm fails with `ENOTEMPTY` while moving Claude Code's old package directory aside:

```bash
rm -rf "$(npm root -g)/@anthropic-ai/claude-code"
npm install -g @anthropic-ai/claude-code@latest || sudo npm install -g @anthropic-ai/claude-code@latest
```

**Comment 1: leftovers survive.** Interrupted runs can leave `.claude-code-*` directories beside the package. Add this line after the first one. If Zsh responds with `no matches found`, there was nothing to remove.

```bash
rm -rf "$(npm root -g)/@anthropic-ai/.claude-code-"*
```

**Comment 2: the path is assumed.** `npm root -g` prints the current global package directory, which may not contain the directory on the `npm error path` line. Switching Node versions with nvm is one way this happens. Tell users to compare the two and, when they differ, delete the directories the error names.

**Comment 3: Windows needs its own command.** In PowerShell, one line removes both the package and the leftovers before the reinstall, and the check from comment 2 still applies:

```powershell
Remove-Item -Recurse -Force "$(npm root -g)/@anthropic-ai/claude-code", "$(npm root -g)/@anthropic-ai/.claude-code-*"
```

**Comment 4: npm 12 isn't handled.** That version skips Claude Code's postinstall step by default, so the reinstall has to follow the npm 12 fix: the native installer, or adding the package to npm's `allow-scripts` setting.

**Comment 5: remove the `sudo` fallback.** If the reinstall or an npm update fails with `EACCES` during the npm 12 fix, the remedy is the native installer. Claude Code's self-update runs npm without `sudo`, so automatic updates would fail with the same error.

**Comment 6: verify.** End the script with `claude --version`.